A product lead at a company that sells kitchenware online has two requests on her desk. One team wants an AI assistant for shoppers, and another wants one for the people who run the store. Before scoping either, she would like to hear how Anthropic approaches both.

Anthropic's webinar "Building Claude Commerce Agents" addresses both sides. In it, Ali Shazal of Applied AI at Anthropic presented the company's new blueprints for consumer agents and for merchant agents. The session was also billed as offering his unfiltered advice from working with teams that build these experiences on frontier AI.

Because the webinar is available on demand, she does not need to have attended live. It is listed at https://claude.com/resources/webinars/building-claude-commerce-agents, where Nick Hernandez, GTM Lead for Commerce at Anthropic, appears as the second featured speaker.